Teachers using a lesson-plan builder stared at a blank pane while Claude passed a long worksheet to a save tool. The developer set `eager_input_streaming: true` on that tool, which stops the API from buffering each tool-input parameter, so fragments stream as they are generated. Then the app's older Amazon Bedrock deployment of Sonnet 4.5 answered with a 400.

Amazon Bedrock supports the field for all models, with a known exception: older deployments of Opus 4.5 and 4.6, Sonnet 4.0 and 4.5, and Haiku 4.5 have returned a 400 on it. When one does, the field should be removed from requests to that deployment, which brings back the buffered default.

Where the field stays on, the API does not validate the streamed parameter, so the app checks the parsed input against the tool's schema before running the tool.